`/analyze-fx-carry` is the LSEG Financial Analytics Plugin's command for evaluating foreign exchange (FX) carry trade opportunities. Its evaluation brings in spot, forwards, the vol (volatility) surface and historical context. The plugin, which lives in Anthropic's anthropics/financial-services repository, also includes an `fx-carry-trade` skill covering carry mechanics, carry-to-vol ratios, and carry dynamics in G10 and EM (emerging market) currencies.